The head of IT at a hospitality group has been asked which staff should try a new link between Claude and the company's finance system, and she needs to decide whom to invite first. The listing for the Datarails FinanceOS connector, on Claude's plugin marketplace, answers this directly. It says the connector is "Built for FP&A teams, controllers, and CFOs who want their numbers at their fingertips." FP&A stands for financial planning and analysis. So the audience the listing names is the planning team, the controller and the chief financial officer. These are the people who work with the actuals, budgets, forecasts and business metrics that the connector brings into Claude, and they form a natural first group for her pilot.